https://www.anthropic.com/claude-fable-5-mythos-5-system-card is the address of a system card, Anthropic's record of safety evaluations and deployment decisions, and the URL names both models it covers: Claude Fable 5 and Claude Mythos 5. It is one joint document for the pair. Claude Mythos 5 is the same model as Claude Fable 5, with the same specifications and pricing, offered for defensive cybersecurity work to organizations verified through Anthropic's verification programs, such as the Cyber Verification Program.